**Inputs to two reporting skills in Claude for Manufacturing**

The `daily-production-report` skill in Claude for Manufacturing reads one input from `breakdown-diagnosis` in chain 4, and that shape is defined by the contract `downtime-record.md`. In chain 3 the skill reads something it wrote itself: its setup turn emits a payload that is kept in the plant profile for every later run, under the contract `floor-layout.md`. A different skill, `trade-study-report`, reads the output of `design-space-explore` through a handoff that carries no chain number, defined in `variant-manifest.md`.